**Does the claude-cookbooks repo have an example of a command for hiring research? I'm poking around the Agent SDK recipes and can't remember where it lives.**

Yes. Anthropic's `anthropics/claude-cookbooks` GitHub repository includes a command called `talent-scan`, which belongs to the chief of staff agent example among the Claude Agent SDK recipes. The file path is:

```
claude_agent_sdk/chief_of_staff_agent/.claude/commands/talent-scan.md
```

Its description states its purpose as "Scan the talent market for specific roles and provide hiring recommendations." That sentence names two jobs: looking at the market for particular roles, and advising on how to hire for them. To find it in a clone of the repository, open the `chief_of_staff_agent` folder and go into `.claude/commands`.